**Worked example: a query with a person, a filter and a time signal**

The `search` skill in Anthropic's enterprise-search plugin (repository anthropics/knowledge-work-plugins) tells Claude how to search a company's connected tools, which it calls sources, in a single query. Suppose a user has chat, email and cloud storage connected and asks, "What did Sarah say about the API spec this week?", adding an `after:` filter with a date. The skill's instructions apply as follows.

**The name.** Sarah is a specific person, so Claude is told to look for her messages, her documents and mentions of her across all sources, here chat, email and cloud storage alike.

**The filter.** Claude is to respect the user's filter syntax and apply it appropriately for each source. The `after:` filter means only results after the given date. In chat and email, dates map to time range filters; in cloud storage, the file query syntax includes modified date.

**The execution.** All three searches go out together. The skill's notes put it this way: "Always search multiple sources in parallel — never sequentially".

**The ranking.** "This week" is a recency signal, and for time-sensitive queries the skill directs Claude to prioritize recency when it ranks what came back.

**The reply.** The skill asks Claude to synthesize the findings into an answer instead of just listing raw search results. The answer carries source attribution, for instance a chat channel and date, an email's sender and date, or a document's name and last-modified date, so that the user can dig deeper into any of them.